**clearing-house and community-triage Compared**

Bolta for Social Media, a plugin in the Claude marketplace, includes a Bolta connector that connects to mcp.bolta.ai and three components: bolta, clearing-house and community-triage. The last two both deal with items that are waiting for the user, but they look at different material and produce different results.

| | clearing-house | community-triage |
|---|---|---|
| Works on | Everything waiting for the user's yes in Bolta | Comments and mentions waiting for the user |
| Possible outcomes | Approve, edit or drop | Reply, leave or hand to a person |
| Form of the result | Numbered advice | A sorted and ranked set |
| Criteria | The user's voice, best posts and what is already scheduled | Urgency and buying interest |
| Listed trigger | 8 or more posts waiting | 10 or more reply drafts, comments or mentions waiting |

The clearing-house component reads whatever is awaiting approval and advises on each numbered item. It checks that advice against three references: how the user sounds, the user's best posts, and the posts already on the schedule.

The community-triage component works on incoming conversation. Each waiting comment or mention lands in one of three groups, depending on whether it should get a reply, be left alone, or go to a person. The ranking reflects how urgent an item is and how much buying interest it shows.

Their thresholds differ in both number and unit. According to the plugin's listing, clearing-house is for use once 8 or more posts are waiting. For community-triage, the listing sets the figure at 10 or more, and it counts reply drafts along with comments and mentions.